Smaller companies cited the cost of implementing AI agents more often than larger ones did, while larger companies more often cited security or compliance. Cost was named by 48% of startups and small and mid-sized businesses, 43% of mid-market respondents and 40% of enterprises. For security or compliance concerns the shares across those same three segments were 36%, 40% and 44%. These figures, on challenges organizations had met or expected to meet in deploying agents, come from the 2026 State of AI Agents Report, a guide on claude.com.